Some organizations manage Claude costs by setting a single default model for all users or by limiting access to frontier models. Anthropic observed that either step can also block employees from a more capable model when a job requires it, and that the right model isn't always obvious in the first place. Its answer, released in beta on December 14, 2026, is meant to spare team members the per-chat decision, sending complex work to a more capable model while simple work uses no more than necessary. That feature is Auto, the model router for Claude Enterprise.